**Why does my rate limits page say "Custom tier"?**

*New here. We just set up Claude Models on Google Cloud (Anthropic managed), and a teammate saw a "Custom tier" badge in the Claude Console. Did we get a special deal? And where do I find our actual numbers?*

The badge tells you nothing about your tier. Every organization on Claude Models on Google Cloud (Anthropic managed) sees **Custom tier** on the Rate limits page, whatever usage tier it is really in.

You can get the limits in two ways. In the Claude Console, go to `platform.claude.com/spending/rate-limits`, the page that carries the badge and shows your organization's rate limits. From code, call the Rate Limits API, which is available on this offering for reading limits.